`role:read:admin`, described as "View all user roles", is the read scope in the Role category of Zoom's classic OAuth scopes. Three APIs are associated with it in the Zoom plugin's scopes reference (anthropics/knowledge-work-plugins): List roles, List members in a role and Get role information. APIs that create, update, delete, assign or unassign roles are not on its list.